A secondhand-furniture marketplace rewrites sellers' messy listing titles, hundreds of thousands a month. The developer's cost comparison has two rows, a Claude Sonnet model and a Claude Opus model with effort turned up, and leaves out Claude Fable 5.1 on the assumption that it is overkill.

A third row is worth adding: Claude Fable 5.1 with effort set to `low`. At that level it is often competitive with Claude Opus and Claude Sonnet models on cost per task while scoring higher, so it belongs in the comparison wherever a smaller model would otherwise run at a higher effort level. "Often" is not a guarantee, and the marketplace's own evals decide. More broadly, the capability gains of Claude Fable 5.1 over Claude Fable 5 appear across effort levels and are largest at the higher settings.